Deciding who holds the owner and admin roles at the parent level is the one power that separates two roles in the admin.claude.com console. A parent organization owner has it, along with control of everything else at the parent level; a parent organization admin manages everything apart from those assignments. Both roles come with centralized management, the Claude Enterprise feature that gives a company's parent organization its own admin console.